Samir maintains an internal documentation system and has written one-off glue code each time an AI application needed to reach it. He wants to learn an open standard for the connection and build both sides himself.

The Model Context Protocol (MCP) is such a standard, and the Claude Academy course "Claude on Google Cloud" devotes a module to it. After "Introducing MCP", the module covers MCP clients and project setup, then defining tools with MCP, the server inspector and implementing a client. Resources receive two lessons, "Defining resources" and "Accessing resources". Prompts also receive two, "Defining prompts" and "Prompts in the client". Samir therefore gets both the defining side and the client side in one module. An MCP review and a quiz come last.